An admin can assign a pooled budget to a group of users. When that pooled budget is the limit that blocks a member's Claude Code request for usage credits, the error leaves the group unnamed and directs the member to ask the admin to raise the budget at https://claude.ai/admin-settings/usage. The message begins `You've hit your team's shared budget`.